A tax manager whose group operates in California and Texas has heard that Delaware treats corporations and LLCs differently. She asks whether one row per state is enough for her two states.

It is not, under the entity-compliance skill in the corporate-legal plugin from Anthropic's anthropics/claude-for-legal repository. The skill applies the same entity-type discipline, meaning that deadlines follow the kind of entity and not only the place, to every other jurisdiction whose filing regimes diverge by entity type. Its examples are her states. In California it contrasts the Statement of Information cadence for corporations with the cadence for LLCs. In Texas, it says, the franchise tax applies to corporations, LLCs and LPs but with different no-tax-due thresholds. When a jurisdiction's reference table is populated, the skill requires it to be indexed by entity type, not just by state.